**A teammate told me advisors only exist as a Messages API tool, so our Managed Agents sessions can't have one. True?**

No. Claude Managed Agents sessions support an advisor too, meaning a second model that the agent can consult, but the configuration lives somewhere else. It is the `advisor` member of the agent's `multiagent` block, and there is no tool definition to write:

```json
{
  "multiagent": {
    "advisor": {"type": "enabled", "model": "..."}
  }
}
```

Replace the `...` with the model that should give advice. Expect fewer settings than the Claude API advisor tool (beta) offers: the Managed Agents advisor has no `max_uses`, `max_tokens` or `caching` options. Its advice also arrives differently, as thread events on the session's event stream instead of `advisor_tool_result` blocks.